`tools[n].function` and `functions[n]` define callable functions in an OpenAI SDK request, and the Claude API's compatibility layer treats them alike. In both, `name`, `description` and `parameters` are fully supported, while `strict` is ignored. OpenAI has deprecated `functions` and recommends `tools`. For strict schema validation, use structured outputs with the native Claude API.